# Prompt review: a risky request in Claude Cowork

**Prompt under review**

```text
Go through the contracts, update the summary file, and cut the pricing section.
```

**Comment 1: "cut" has two readings.** In Claude Cowork, where Claude acts on real files, "cut the section" can mean remove it from view or delete it from the file. Whenever the wrong reading of a destructive verb would be irrecoverable, the prompt should say which one is meant.

**Comment 2: "update" is ambiguous too.** Claude could take "update the file" as an instruction to rewrite it or as an instruction to add to it.

**Comment 3: no bounds are named.** Nothing says which contracts are in scope. A limit such as "Only contracts that closed in Q3" narrows what Cowork does and hands the author a clear line for spotting drift.

**Comment 4: the built-in confirmations are only the floor.** Claude always asks before deleting files, and in the default permission mode it asks before sending or sharing as well. Cowork is still an autonomous tool with access to files, apps and connectors, so the user's own precautions, precise wording among them, go on top.

**Revised prompt**

```text
Only contracts that closed in Q3.
In the summary file: Add a new appendix; don't rewrite the existing sections.
For the pricing section: Remove the section from the draft, but keep the file.
Don't message anyone — draft only.
```

**While it runs.** The author doesn't have to validate every command. If Claude touches files or sites that the prompt never mentioned, or the scope grows past the Q3 contracts, the author should stop the task. A sense that something feels off counts as a real signal.